# Specifying a pre-deploy lint for MCP tunnel proxy configuration

A small lint step can catch configuration mistakes before the proxy for MCP tunnels (Claude Platform, research preview) ever loads the file. These five rules make a reasonable specification.

1. **Required fields exist.** Fail when `listen_addr`, `tls.cert_file`, `tls.key_file` or `routes` is missing. They hold the listening address and port, the paths to the server TLS certificate and its private key, and the mapping to upstream MCP servers.
2. **`routes` is a flat map.** Its type is `map[string]string`, so a YAML list is wrong.
3. **Short keys have a domain.** A bare subdomain key such as `wiki` works only when `tunnel_domain`, the base domain assigned to the tunnel, is set. With an empty `tunnel_domain`, each key has to be an exact full hostname.
4. **Upstreams have three parts.** Every value is exactly `scheme://host:port`, port included. The proxy itself rejects a value containing a path at config load, reporting `invalid upstream (must be scheme://host:port)`.
5. **One IP policy only.** `upstream.allowed_ips` and `upstream.disable_ip_validation` are mutually exclusive. Omitting both is fine: validation stays on and permits the RFC1918 private ranges. Entries in `allowed_ips` are IPv4 CIDR ranges or single addresses. A warning is sensible when `disable_ip_validation` is enabled, because it switches validation off entirely.

This fixture, with placeholder values, should pass all five:

```yaml
listen_addr: 0.0.0.0:8443
tunnel_domain: tunnel.example.com
tls:
  cert_file: /certs/server.crt
  key_file: /certs/server.key
routes:
  wiki: http://10.20.0.8:8080
upstream:
  allowed_ips:
    - 10.20.0.0/16
```

Deleting the `tunnel_domain` line should trip rule 3, and changing the upstream to `http://10.20.0.8` should trip rule 4.